**Q: We haven't hooked up our ERP to anything. I take it `supplier-quote-request` is useless to us until we do?**

It is usable now. The `supplier-quote-request` skill in the Claude for Manufacturing plugin requires no connector, and it runs on an uploaded drawing, pasted quantities and pasted bids. Connections add sources for it to read. From an ERP, either Oracle NetSuite or Infor M3, it can read the item master, usage history, vendor records and purchase-order history. From Microsoft 365 it can read drawings, specifications, templates and supplier replies. With or without connectors, nothing goes to a supplier except by the buyer.